A channel owner may want to weigh Shorts against long-form videos, set up title and thumbnail tests, or measure traffic to a website without claiming more attribution (credit for the origin of visits) than is warranted. All three jobs appear in the Claude marketplace listing for a single plugin, which says it handles the comparison of Shorts and long-form carefully. That plugin is YouTube Analytics - Automations.app.